**Detecting a forged OAuth callback from Zoom**

To tell a forged OAuth callback from a genuine one, an app compares two values: the `state` that Zoom returns in the callback and the `state` saved in the user's session. A mismatch means the request is rejected as Cross-Site Request Forgery (CSRF). The comparison depends on earlier work, since the app must create a random state before it redirects the user to OAuth and must keep it in the session. Generate, store, receive, verify and reject on mismatch are the five steps set out in the OAuth state-parameter page of the Zoom plugin, a partner-built plugin for Claude.